**`limit` in List Telemetry Destination Workspaces**

`limit` is an optional numeric query parameter (int32 format) of List Telemetry Destination Workspaces, the beta Claude API endpoint that returns a telemetry destination's workspace list. It sets how many entries each page holds. Values between 1 and 1,000 are accepted, and the default is 20. This request asks for pages of 100 entries:

```bash
curl "https://api.anthropic.com/v1/organizations/telemetry_destinations/$DESTINATION_ID/workspaces?limit=100" \
    -H 'anthropic-version: 2026-10-21' \
    -H "Authorization: Bearer $ANTHROPIC_API_KEY"
```